**How one MCP server advertises many tools**

A server that offers both a calculator and a weather lookup can describe the two in one reply. The Model Context Protocol (MCP, version 2026-07-28) makes this possible by listing tool metadata as an array, one object per tool. Every object identifies the tool with `name`, labels it with `title`, explains it with `description` and defines its inputs with `inputSchema`. The array itself is the `tools` field of the result that the server sends in response to a client's `tools/list` request, so `calculator_arithmetic` and `weather_current` appear side by side.